Not every agent file should be removed from `.claude/agents/` once a project's setup has been migrated to a Claude Code plugin. Some agents set fields that have no effect in the plugin's copy, because agents loaded from a plugin disregard them. Before deleting an original, open it and look for any of these fields, and keep the file if one is set: `permissionMode`, `hooks`, `mcpServers`, and `initialPrompt`.